**The monorepo that never gets a push reminder**

Piotr's small repositories get an end-of-turn prompt to commit and push, but sessions on his huge monorepo end quietly with changes still on disk.

He runs Claude Code self-hosted runners (public beta, Team and Enterprise plans) with the reference Stop hook, which runs when Claude finishes responding. Its `git status` call skips `core.fsmonitor`, so on a large checkout it can take longer than the 10 seconds that the reference settings allow. A hook that times out ends the turn with no prompt.

Piotr raises `timeout` in the Stop hook settings in `~/.claude/settings.json` on the runner host, choosing 60 for his checkout, and then restarts the runners:

```json
{
  "hooks": {
    "Stop": [
      {
        "hooks": [
          {
            "type": "command",
            "timeout": 60,
            "command": "\"$CLAUDE_CONFIG_DIR/hooks/stop-hook-nudge.sh\""
          }
        ]
      }
    ]
  }
}
```